**Choosing source or binary distribution for a Rust MCP server**

A Rust developer who wants to ship an MCP server as source code does not have to fall back on a binary-packaging workaround, and one who wants to ship a prebuilt binary can do that too. The MCP Registry (currently in preview) treats each route as first-class, and the author picks. Source distribution via crates.io is declared in `server.json` as `registryType: cargo`. Binary distribution via GitHub or GitLab Releases is declared as `registryType: mcpb`, the MCPB package type.